Suppose an engineer joins a project that uses Claude and asks for instruction that proceeds one step at a time. Replicable code samples and a list of term definitions are different formats from what this person asked for. The matching Claude Platform learning resource gives step-by-step lessons on how to build with Claude. It is called Courses, and Anthropic offers it at https://academy.claude.com/courses.